**Q: "Reverse engineer" and "boundary checks" in `/validate-data`: what do they mean?**

Both are cross-validation techniques in the `/validate-data` skill of Anthropic's Data Analyst plugin, used to sanity-check the results of an analysis.

Reverse engineering rebuilds a total from its parts. The skill's example is revenue: if total revenue is X, per-user revenue multiplied by user count should approximately equal X. The match is expected to be approximate rather than exact.

Boundary checks narrow the data down to a very small slice. You filter to a single day, a single user or a single category, then ask whether those micro-results are sensible.